**Locating a project's Claude Code scheduled task run**

A Claude Code scheduled task in a new-experience project ran in its own session, yet the unfiltered Claude Compliance API remote session list for your Claude Enterprise organization doesn't show it. That listing excludes such runs. Filtering by project can surface a run that has a separate session if its start was November 24, 2026 or later, and it does return runs held inside the project conversation or a thread. The filter to add is `project_ids[]`.